Someone at a landscaping franchise has a list of claude.ai project IDs and a simple question: which of these still have no billing labels at all? The developer has been tracking it in a notes file that nobody trusts.

The labels are Claude Enterprise project tags, and the Admin API, in beta for eligible organizations, can read the current ones. `retrieve` returns a project's tags, and for a project with none, `tags` is the empty map `{}`. A Python check:

```python
import anthropic

client = anthropic.Anthropic()

project_tags = client.beta.organization.apps.projects.tags.retrieve(
    "claude_proj_01KGp4eZNug9ri4kE35RSppq"
)

if not project_tags.tags:
    print("no tags yet")
for key, value in project_tags.tags.items():
    print(f"{key}: {value}")
```

Run over the list, it finds the gaps. The same call confirms that an update took effect, or shows what a project has before it is changed. The client reads an Enterprise Admin API key from `ANTHROPIC_API_KEY`; the `read:project_tags` scope covers `GET` requests.